# Design note: one log line per tool result

**Goal.** Our activity feed, built on the Claude Agent SDK for TypeScript, prints one line for each built-in tool result. This note records which field supplies that line for five tools, and why a single rule does not cover them.

**Tools with a `message` string.** `EnterPlanMode` returns only `message`, a confirmation that plan mode was entered, so the feed prints it unchanged. `EnterWorktree` also returns `message`, plus the git worktree's `worktreePath` and, optionally, `worktreeBranch`. The feed appends the path always and the branch when it is present.

**A tool whose `message` needs context.** `PushNotification` returns `message` along with delivery details. The optional booleans `pushSent` and `localSent` indicate whether a push or a local notification went out, and `sentAt` is an optional string. When delivery was skipped, `disabledReason` explains why with one of three values: `"config_off"`, `"user_present"` or `"no_transport"`. The feed shows that reason first whenever it is set.

**A tool without `message`.** `RemoteTrigger` returns the API response for the trigger operation: the status as a number in `status` and the body as a string in `json`. An optional `summary` may accompany them. The feed uses `summary` when available and otherwise prints `status`.

**A tool that returns an array.** The listing of available MCP (Model Context Protocol) resources arrives under the tool name `ListMcpResourcesTool`, although its type is called `ListMcpResourcesOutput`. The feed must match on the name with the `Tool` suffix. The output is a bare array, so the line reports its length and groups entries by the required `server` string. An expanded view shows `name` and `uri`, and adds `description` and `mimeType` for entries that have them.